The daily briefing, also called the daily prep stack, is one of three Claude Cowork workflows shown in Anthropic's on-demand webinar "How Anthropic's sales team run their week with Cowork." It assembles a seller's data before the first meeting of the day. Travis Bryant and Brittney Tong, both members of Anthropic's sales team, present it among the workflows they use every week.